**`event_start` and `event_delta` are best-effort**

`event_start` and `event_delta` are the streaming deltas that the Claude API's beta Stream Session Thread Events endpoint sends when the `event_deltas[]` query parameter is set. They preview a Managed Agents event while it is being produced, and they are best-effort. The complete content comes in the final event when that event is produced. One exception applies: a model request cut short by an error or interrupt yields no final event, and `span.model_request_end` closes its preview.